**Runbook review: rolling out a Covered Model under zero data retention**

A team on the Claude API, in an organization that uses zero data retention (ZDR), drafted a runbook for adopting Claude Fable 5.1 in its `analytics` Workspace. Claude Fable 5.1 is a Covered Model, which means it requires 30-day data retention. The draft lines and the reviewer's comments follow.

> 1. Any engineer in the Workspace enables retention in the Claude Console.

This needs a named person with the right role. An Admin, Owner, or Primary Owner of the organization has to make the change. Engineers with other roles who belong to the Workspace will see the setting but be unable to alter it.

> 2. Warn all teams that the organization is leaving ZDR.

The warning overstates the change. ZDR stops applying only to `analytics`, and only while retention is on there. Other Workspaces aren't affected.

> 3. Earlier requests from `analytics` will come under retention after the switch.

Remove this line. The change isn't retroactive, and it applies only to requests sent after retention is turned on.

> 4. Test right after the change and escalate at once on any failure.

Testing immediately is reasonable, because the change applies to new requests right away. Allow for the rare case in which it takes up to an hour. Add the error text as well, so that testers recognize it. A request to a Covered Model from a Workspace with retention off returns a message like this:

```
In order to access this model, your organization or Workspace must have data retention enabled.
```